**Hiding the first notice about deprecated Claude Desktop configuration fields**

Users whose organization configuration contained a deprecated field were set to receive a dismissible notice twice: from September 10, 2026, and again during the last 24 hours before the field's cut-off. This covered third-party (3P) deployments and also standard deployments with such a field in their device-management profile. From the notice, Details listed every field, replacement, cut-off date and resulting change, while Copy report placed a plain-text administrator summary on the clipboard. Admins could suppress the first appearance, but not the 24-hour reminder, with a key added in Claude Desktop v1.40609.0 (2026-08-27): `disableConfigDeprecationWarnings`.